**Q: I was browsing the Zoom plugin in Anthropic's knowledge-work-plugins repo and found a skill with "component-view" in its name. What does it cover, and what makes it kick in?**

That is `zoom-meeting-sdk-web-component-view`, one of the skills in the partner-built Zoom plugin in Anthropic's knowledge-work-plugins GitHub repository. It covers Zoom Meeting SDK Web Component View, which provides embeddable Zoom meeting components with a Promise-based API. The skill's front matter marks it `user-invocable: false` and lists trigger phrases, among them "meeting sdk component view", "zoommtgembedded", "zoomapproot", "embeddable meeting ui" and "custom meeting ui". The skill describes the approach as ideal for React, Vue and Angular apps and for custom layouts.